# Self-check quiz: the advisor tool in longer conversations

These questions concern the advisor tool of the Claude Messages API, in beta behind the header `advisor-tool-2026-03-01`. The executor is the model that handles the request, and the advisor is the model that it consults.

**1. True or false: the tool's `caching` object marks the point up to which content is cached.**
False. That describes `cache_control` on content blocks, which is a breakpoint marker. `caching` merely enables or disables caching for the advisor, and the server picks the cache boundaries.

**2. Does the definition reject `cache_control`, given that it has `caching`?**
No. Alongside `type`, `name`, `model`, `max_uses`, `max_tokens` and `caching`, it accepts the properties common to all tool definitions, which are `cache_control`, `allowed_callers`, `defer_loading` and `strict`.

**3. `max_uses` caps advisor calls per turn and is set to 2. Request A makes two advisor calls. Request B ends with a message made up solely of `tool_result` blocks. How many advisor calls remain?**
None. Request B continues the turn, so A's calls count. A request that resumes after `pause_turn` is treated the same way.

**4. Does the answer change if the turn is resumed with a resumption token?**
Yes. With Resumable Messages (beta), the cap is per request, so the turn can exceed two calls.

**5. Midway through a conversation, `model` in the tool changes from `claude-opus-4-8` to `claude-opus-5-6`. Name two things to consider.**
First, results move from plaintext `advisor_result` to encrypted `advisor_redacted_result`, so the application needs handling for both. Second, the switch is an edit to `tools`, which calls for checking the multi-turn rules first when thinking blocks are in the conversation.